To keep costs easy to trace, a concierge medicine startup plans to give each high-touch patient a separate Claude API workspace, labeled with the patient's name and condition.

That label puts health details in a field that isn't meant to hold them. Under Anthropic's Business Associate Agreement (BAA), the contract behind HIPAA readiness for the Claude API, four kinds of fields are not expected to contain protected health information (PHI): workspace names, user information (name, email, phone number), billing data, and support tickets. PHI means any individually identifiable health information, and a name paired with a condition qualifies.

The startup should give its workspaces neutral names such as "care-plans-production". Details about a patient go in message content, meaning prompts and Claude's responses, where HIPAA safeguards protect them. The same habit applies when staff fill in account details or write to Anthropic support.